**Telling a retried denial from a conflicting decision**

A script that denies members' requests for higher spend limits may find a request already resolved. Either it was denied before, which makes the call a retry, or it was approved, which makes the denial a conflict. The status code separates the cases: the retry gets 200, and the conflict gets 400 with "spend limit increase request is already approved". That is how the `/deny` action for spend limit increase requests works in the public beta Claude Enterprise Admin API, offered to Enterprise plans with usage credits on.